# Troubleshooting: why a PR Steward action was blocked, or was not

These entries cover PR Steward, the Claude Code agent that works on open GitHub pull requests as a GitHub App, running in an Anthropic-hosted environment.

**PR Steward could not push a tag or delete a branch.** This is expected. Anthropic's service refuses those requests from a session acting as its GitHub App. It also refuses approving a pull request, writing check runs, and changing branch protection, rulesets, or statuses.

**The session needed permission and did not get it.** PR Steward sessions start in auto mode, and a request for permission is denied.

**A usual merge or force-push command was denied.** Commands that merge, turn on auto-merge, or force-push meet two checks ahead of GitHub's branch rules. Permission rules deny the usual commands for these actions, and auto mode's check judges any command that no rule matches.

**A merge or force-push went through.** The two checks are not a guarantee. The permission rules match the text of a command, and auto mode's check is a model's judgment, so a command written in another way can pass both. Anthropic's service does not refuse these requests afterward. Merging, turning on auto-merge, force-pushing, pushing to a branch other than the pull request's, and dismissing a review are among the requests it allows. The control for them is GitHub's branch rules, which apply only on branches that have rules. Check whether the affected branch had rules, and add them if it did not.